**Copying a workspace's compartment ID by hand**

To list a Claude Platform workspace in the AWS KMS key policy of a customer-managed encryption key (CMEK), you need its compartment ID. In the Claude Console the value is labeled **Compartment ID** and sits beneath the **Encryption key** heading. It shows for the workspace picked in the dropdown menu at the top. The page holding all of this is Data retention (https://platform.claude.com/data-controls/retention).